**Q: I defined my own tool and sent it to the Claude API. What do I actually get back when Claude wants to use it, and how do I answer?**

When Claude calls a user-defined tool (one whose schema you wrote and whose code you run), the API response includes a `tool_use` block. That block carries the name of the tool and a JSON object holding the arguments.

Your application then does three things:

1. Extract the arguments from the `tool_use` block.
2. Run the operation, whether it is a database query, an HTTP call, a file write, or something else.
3. Put the output in a `tool_result` block and send it on the next request.

The output therefore travels in a new request to the API, which lets Claude continue with the result.